**Claude called `wait` and my tests have minutes left. Do I keep replying "not yet" until they finish?**

In the typical flow you hold off and leave the `wait` call unanswered until the work is done. With async tools on the Claude API, a `run_tests` tool that takes 4 minutes needs three requests:

1. You send the user's task, and Claude calls `run_tests`.
2. You immediately send a result with `status: "running"`. Claude says that the tests are running and calls `wait`.
3. Once the tests finish, you send a result for `wait` together with a second result for `run_tests` that holds the outcome. Claude reports which test failed.

The 4 minutes pass between requests 2 and 3. This needs a model that supports async tools.